`helm upgrade` with `--set setup.force=true` runs setup on a Claude Enterprise MCP tunnel so that it issues a server certificate from the new certificate authority (CA) you supplied. Use the chart version and digest from your records.

```bash
helm upgrade mcp-tunnel \
  oci://us-docker.pkg.dev/anthropic-public-registry/charts/tunnel:<chart-version>@<chart-digest> \
  -n mcp-tunnel \
  -f values.yaml \
  --set setup.force=true
```

Argo CD installs instead run one full sync with `setup.skip: false`, then return it to `true`. The step places the new certificate in service, and `helm rollback` won't reverse that.